**Which Claude Desktop on 3P setups support Code Mode, and does it work over SSH?**

Code Mode, the experimental Claude Code feature where Claude writes scripts that call its tools, has two requirements in Claude Desktop on third-party (3P). First, Claude Desktop must connect directly to one of these providers:

* Amazon Bedrock
* Amazon Bedrock Mantle
* Google Cloud's Agent Platform
* Microsoft Foundry

Second, the app must not be managed from the Enterprise Admin Console. Where both hold, a user can turn Code Mode on in their own Claude Code `settings.json`, and Code sessions on the device and on Linux and macOS SSH hosts can then run in it. Administrator settings can still keep it off, for example `REPL` in `disabledBuiltinTools`.